**Q: We revised our negotiating positions last month, and I'm a bit nervous about redoing setup in the commercial-legal plugin. Will I get to see what changes before my old profile is replaced?**

Yes. When you explicitly ask to re-run setup in Anthropic's commercial-legal plugin, for example by saying "let's redo the interview" or "my playbook changed", the cold-start-interview skill tells Claude to run the interview again and show a diff before overwriting the practice profile. The practice profile is the plain-text configuration file holding your playbook positions and escalation matrix, and the diff is a comparison of the existing version with the new one. You can also start the re-interview with the `--redo` flag:

```
/commercial-legal:cold-start-interview --redo
```